# Hook policy in Claude Desktop SSH sessions

An SSH session in Claude Desktop runs Claude Code on a remote machine, and Claude Code there reads that machine's managed settings, the configuration that administrators deploy. Hook policy for these sessions therefore goes on the remote machine, not on users' computers. A hook is a command that Claude Code runs at an event such as `PreToolUse`, and it can block an action.

Restricting hooks takes one key. With `allowManagedHooksOnly` set to `true` in the remote machine's managed settings, only the hooks that the organization deploys run. After setting the key, the administrator starts a new session.

Plugins need more work. Claude Desktop copies plugins to the remote machine but omits some plugins' hooks when it does. For a plugin's hook to block actions in SSH sessions, an administrator defines the hook in managed settings on each remote machine.

Two places on the machine can hold that definition: the managed settings file or the Claude Code mobile device management (MDM) policy. The administrator first confirms that Claude Code applies the chosen source, because by default it selects one managed source by rank and ignores most keys in lower-ranked ones. Everyone the hook applies to must be able to read the file. Server-managed settings are the wrong home for the hook, since they also apply on computers that lack its scripts.

A hook deployed this way is not tamper-proof. It runs under each user's own login, so a user can get around it, and Claude can as well wherever it is allowed to change that user's files. A limit that users can't lift has to come from the remote machine's own accounts and permissions.